**Q: Our company routes Claude Code through a Claude apps gateway that caps how much I can spend. Can I get that cap into my status line?**

Yes. When you're behind a Claude apps gateway with spend limits, the JSON that Claude Code feeds your status line script includes `rate_limits.spend_limit`, an object describing the limit that applies to you. Two conditions apply: you need Claude Code v2.1.251 or later, and the object shows up only after the session's first API response. Since it is missing at the start of a session, read it with a fallback:

```bash
jq -r '.rate_limits.spend_limit.used_percentage // empty'
```